**Holding `output_config.effort` constant**

The top-level `output_config.effort` in the Claude Messages API should stay fixed under two combined conditions: the application depends on prompt caching over a long session, and the model lacks per-message effort, the feature that changes levels through a `system` message while keeping the cache. In that case, select a level when the session begins and send the same value on every request, since a change can invalidate cached prefixes.